Two weeks apart, two pull requests (PRs) in Fatima's scheduling app formatted dates without a time zone, and Claude's review flagged both. Her habit has been to post a reminder in team chat, where it scrolls away.

The durable place for the correction is `CLAUDE.md`. When Claude's PR review flags a mistake for the second time, the correction goes into `CLAUDE.md` as part of that review. Review reads that file, so the mistake is caught from the next PR onwards. For Fatima, the second date finding is the trigger: the rule about time zones is added to `CLAUDE.md` during that same review.

The feedback also runs the other way. Review flags when a change has made `CLAUDE.md` outdated, so if a later PR replaces the app's date handling, Fatima can learn from the review that the file needs updating.